After lunch, a game developer sits back down and cannot remember how many Claude Code tasks she left going that morning, or which have finished. Rather than hunting through terminal windows, she can look at agent view in the Claude Code CLI, a research preview that Anthropic announced on May 11, 2026. It shows one list holding every session she has. That list covers sessions that are still running, sessions that are waiting on her, and sessions that are done. Because all three states appear together, she can see in a single place what is still in progress, what needs her input, and what has completed. Pressing the left arrow from any session brings the list up.